After following the SPIRE quickstart, an operator has SPIRE Server and Agent, but a default install lacks the component that publishes `/.well-known/openid-configuration` and the JWKS (JSON Web Key Set) endpoint for the trust domain's JWT signing keys. Anthropic's Workload Identity Federation needs those in `discovery` mode so that JWT-SVIDs, SPIRE's signed identity tokens, validate the way other OIDC tokens do. The missing piece is deployed next to SPIRE Server as its own service: the SPIRE OIDC Discovery Provider.